**Decision guide: CLAUDE.md, a skill, or a hook in Claude Code?**

Claude Code gives you three places to put a rule. CLAUDE.md is the file for standing conventions, a skill is a packaged procedure that its description triggers, and a hook is code that runs. Three questions sort most cases.

**Is skipping the rule unacceptable?** Then use a hook. CLAUDE.md and skills are both instructions that Claude follows, whereas a hook is code that actually executes. A rule that Claude must not be able to skip should not be left to instruction-following.

**Does the rule apply all the time?** Then it goes in CLAUDE.md. Naming rules and conventions about where files go are the typical contents.

**Is it tied to a particular kind of task?** Then it is a skill. Procedures and reference material for one type of work belong there. Release checklists, migration recipes and pre-PR checks all fit.

| What you have | Where it goes |
|---|---|
| A convention that always applies | CLAUDE.md |
| A procedure or reference for one kind of task | Skill |
| A rule that Claude must not be able to skip | Hook |

**When does a procedure deserve its own skill?** The rule of thumb is low on purpose: a multi-step instruction that you have typed twice is a skill.

**Will many skills crowd the context?** Very little. Until a skill is needed, only its description loads into context, so packaging every procedure that you repeat carries little cost.